**Q: Weird one. Claude Desktop says "Your organization allows SSH sessions only on Linux hosts it has set up for Claude," but the machine I'm connecting to *is* Linux. What gives?**

Check the login shell of your SSH user. When the host already runs Linux, the fix for this message is to switch that user's login shell from PowerShell to some other shell.

The full text, `Your organization allows SSH sessions only on Linux hosts it has set up for Claude.`, appears in SSH remote sessions on devices with `sshHostProgramsPreinstalled` on. For anyone whose host isn't Linux, the answer is to connect to a Linux host on which the administrator preinstalled Claude's programs.